**Q: Where do the approval levels from the commercial-legal cold-start interview actually get used?**

Two skills in the commercial-legal plugin of Anthropic's claude-for-legal repository draw on them. The approval levels record who must sign off on terms above playbook, risks needing a second opinion and decisions beyond your authority. `/escalation-flagger` uses that matrix to draft the escalation ask, the request that goes to the more senior approver. `/review` uses the same matrix to decide whether a flagged term falls within your own authority or someone else's. As the interview script puts it, this is how the plugin knows when to say "you can handle this" versus "loop in [X]."